**Working style of Claude Opus 5.6 compared with Claude Opus 5.5**

Claude Opus 5.6's working style differs from Claude Opus 5.5's in three areas:

- **Research:** With search or document tools, it might read more, sometimes more than the task needs. If costs rise, keep its research focused.
- **Writing:** It writes more concisely, and in rare cases it's too terse for detailed work such as legal review. Ask for full detail there.
- **Plans:** In agentic coding, it might call tools before saying what it plans to do. Ask for progress updates if users need the plan first.

Make these prompt adjustments in new conversations, which avoids editing earlier turns.